Plan is the Claude Code permission mode for research and proposals: Claude investigates and suggests changes but does not edit anything. Reads run freely. Commands that Claude runs to explore get extra handling when auto mode is available. In that case auto mode's classifier, a separate model that reviews actions before they run, checks those commands, and the ones it approves run without a prompt.